A contracts administrator at a managed security provider is filing partner paperwork. She searches her archive for an older edition of Anthropic's rules for cyber defense partners so she can compare changes, and finds nothing.

No earlier edition exists. Version 1.0 of the Anthropic Cyber Defender Program Requirements was the initial version, with an effective date of November 16, 2026. The requirements apply to organizations approved to offer managed services or constrained products through the Cyber Verification Program (CVP), and they supplement the Anthropic Cyber Defender Partner Addendum. She records version 1.0 and that date as her baseline. Anthropic may update the requirements under Section 9(b) of the Addendum, and each version states its own effective date. Unless the notice of update says otherwise, a prior version continues to apply to an offering during any transition period that Section 9(b) provides.